**Only certain groups** is an access option in the Enterprise set-up for Claude Science (beta) in Claude. It starts selected when the admin had limited the standalone Claude Science app by role. Keeping it has two effects: no connectors are added, and no plugins turn on until groups are added at the end of set-up. To add groups afterward, go to **Organization settings > Claude Science** and select **Set access** next to each set of plugins.